A bootcamp mentor, Tomás, hands new students one line to paste so that they can get Claude Code on their laptops through npm. Several students have just set up fresh toolchains, and he doesn't know which npm release each of them has.

Before anyone pastes the line, each student should check the npm version in their own shell:

```bash
npm --version
```

When the printed version starts with `12`, the standard npm install of Claude Code is not the route to take. Those students follow the "Fix an npm 12 install" procedure in the Claude Code docs instead.

Everyone else can use the usual global install, which requires Node.js 18 or later and is run without `sudo`:

```bash
npm install -g @anthropic-ai/claude-code@latest
```